When an embedded Zoom web SDK misbehaves, the symptom points to the fix. Cross-origin errors lead to the CORS configuration, a SharedArrayBuffer error leads to adding the Cross-Origin-Opener-Policy and Cross-Origin-Embedder-Policy headers, and a blocked camera or mic leads to the `allow` attribute on the iframe. These three pairings make up the troubleshooting table in the Zoom plugin's Web SDK Embedding guide for Claude.